The probe script `drop_block_probe.py` replays captured Claude API conversations to find preserved-thinking breaks, cases where an edited history invalidates earlier reasoning. It protects against a useless capture in three ways. With `--dry-run` it reports the number of thinking blocks it will replay and sends nothing. It issues a warning for any conversation whose maximum replayed-thinking count is zero. It also prints the model ids in the capture, so they can be compared with the target model.

```text
python3 shared/preserved-thinking-migration/drop_block_probe.py captures/ --dry-run
```